**The service I'm connecting needs several custom headers, one holding a long token. What can a Claude Tag `bearer` credential hold?**

In the Claude Tag API (beta, available only to Claude Enterprise organizations), the `headers` field of a `bearer` Bundle credential takes from 1 to 16 entries. Within each entry, the header's `name` can be up to 128 bytes and its `value` up to 8,192 bytes.

Your long token therefore has to fit in 8,192 bytes as a single header value. Both size limits are in bytes, so measure the encoded length. An empty `headers` field, a seventeenth header, or an oversized name or value makes the request return `400` with no error code.